To get Claude's commands and skills for month-end close, reconciliation and variance analysis, a user adds a marketplace and then installs from it, in that order:

```bash
claude plugin marketplace add anthropics/knowledge-work-plugins
claude plugin install finance@knowledge-work-plugins
```

In the second line, `finance` is the plugin and `knowledge-work-plugins` is the marketplace added by the first line. These two commands are the installation steps given in the README of Anthropic's Finance & Accounting plugin.